Claude Cowork and chat are now one Claude, according to an entry in Anthropic's Claude changelog. The entry states that everything Cowork does is available from any conversation, so a user can hand Claude a bigger task, such as a report, a spreadsheet, or a presentation, inside an ordinary chat. Anthropic described the change as a rollout that starts on Pro, Max, and Ultra plans.